# Manager, Container, Element: The Layers of Zoom's Windows Custom UI

The Custom UI mode of the Zoom Meeting SDK for Windows, as the partner-built Zoom plugin in anthropics/knowledge-work-plugins documents it, rests on three layers of objects that are created in sequence while a meeting connects.

At the top is the manager, produced by the global call `CreateCustomizedUIMgr(&pMgr)`. Its listener is attached next with `pMgr->SetEvent(&listener)`, which registers for destroy notifications. The manager then makes the video container, the rendering surface, through `pMgr->CreateVideoContainer(&pContainer, hParentWnd, rc)`. The container has a listener of its own for layout and render events, set by `pContainer->SetEvent(&containerListener)`, and its appearance is configured with `Show()` and `SetBkColor()`. Last come the video elements, render slots created by `pContainer->CreateVideoElement(&pElement, type)`.

The `type` argument takes one of three values. `VideoRenderElement_ACTIVE` is the active speaker element, `VideoRenderElement_NORMAL` shows a specific participant, and `VideoRenderElement_PREVIEW` displays the local camera before joining, for pre-meeting camera setup.

Arranging those elements is the app's job. On `onLayoutNotification(RECT wnd_client_rect)`, the app should work out all element positions afresh and re-apply them with `SetPos`. The plugin's sample arrangement reserves the upper 70% of the area for the active speaker and divides the lower 30% horizontally into equal gallery tiles.

Drawing the video is the SDK's job, and three groups of DLLs are relevant to it. Core video rendering belongs to `zVideoUI.dll`, `zVideoApp.dll` and `zVideoAppFrame.dll`. The FFmpeg decoders are `avcodec_zm-59.dll`, `avutil_zm-57.dll` and `swscale_zm-6.dll`. The files `clDNN64.dll` and `mkldnn.dll` are Intel DNN libraries for AI features such as background blur.